`PostToolUse`, `SessionStart` and `SessionEnd` are three items included in the Diversion plugin for Claude Code, which links conversations to commits in Diversion and synced Git repositories. Each runs at a particular moment: `PostToolUse` runs after a tool call, `SessionStart` runs when a session starts, and `SessionEnd` runs when a session ends.